**Tagging Claude apps gateway telemetry with an environment or namespace**

To mark telemetry from sessions signed in through the Claude apps gateway as production traffic, or to give it a namespace, an administrator adds constant labels such as `deployment.environment.name: prod` or `service.namespace: claude`. They travel as OpenTelemetry resource attributes, and all collectors the gateway forwards to see the same ones. The `gateway.yaml` setting that holds them is `telemetry.resource_attributes`, which works alongside `telemetry.forward_to` and `listen.public_url` and needs Claude Code v2.1.281 or later on each gateway replica.

```yaml
telemetry:
  forward_to:
    - url: https://otel-collector.internal.example.com
  resource_attributes:
    deployment.environment.name: prod
```